# Design Note: Handling Both MCP Protocol Eras

**Context.** The Model Context Protocol (MCP) specification uses three terms for interoperability across revisions. Modern versions, from revision `2026-07-28` onward, send version, identity and capabilities as per-request metadata. Legacy versions, up to and including `2025-11-25`, open a session through an `initialize` handshake. Dual-era describes an implementation that supports both.

**Server option A: dual-era.** A server that wants to reach legacy clients as well as modern ones MAY implement both behaviors, accepting the `initialize` handshake from the first group and per-request metadata from the second. This is optional.

**Server option B: modern only.** Legacy clients may still send `initialize` to such a server. In any error it returns to that request, whatever the transport, the server SHOULD name the protocol versions it supports. The reason is that legacy clients have no fall-forward mechanism, so the error text may be the only diagnostic that reaches their users.

**Client state.** A client that interoperates with both kinds of servers has to determine each server's era. That determination describes the server as a whole, not a single request, which makes it cacheable:

- On stdio, the client SHOULD keep the result for the lifetime of the server process.
- On HTTP, the client SHOULD keep the result for the lifetime of the origin.
- Across restarts of the same server configuration, the client MAY persist the result.

A persisted value remains an assumption. If it later fails, the client probes the server again.